An identity engineer searches a role's permission list for an OAuth scope he knows by its usual text, with colons and slashes, and gets no match. The list came from the `anthropic_beta_rbac_role_permissions` data source in the Anthropic Terraform provider (public beta), where `connector_scope.scope` is the OAuth scope a permission names, one the role may receive when tokens are minted for the connector.

The `scope` field follows the same encoding rule as the `tool_name` field of `connector_tool` grants. A scope containing characters outside `[a-zA-Z0-9_-]`, or colliding with a reserved form, appears server-encoded in a stable `{prefix}_{32-hex}` form, a shortened readable prefix plus a hash. OAuth scopes routinely contain `:` and `/`, which fall outside that character set, so most scopes appear encoded. His failed text search does not show that the grant is missing.